**Private CAs, temporary egress and expiry dates on a new Agent Proxy**

A host that sessions need may use a private certificate authority, and in that case the CA has to be trusted on the Linux VM that runs Claude Code's self-hosted Agent Proxy, a public beta. The standard for every such host, private CA or not, is that a request from the VM gets back an HTTP status without a TLS error. Once setup is over, record the expiry dates of the proxy's certificates and of the Agent Proxy key. Where an outbound allowlist is in use, shut the egress that was opened just for setup.